**Q: I just reached the MCP part of "Building with the Claude API" on Claude Academy. What am I going to build?**

You build a chatbot that runs in the terminal. It is a CLI-based program, and its users interact with a collection of documents through a command-line interface. The purpose is to show how Model Context Protocol (MCP) clients and servers work together, so the project gives you practical experience with both sides of the architecture. Once setup is finished, you should be able to say what the client does and what the server does, and to tell whether a reply came through a tool or straight from the model.